**Gateway spend-limit support in the Claude Code usage warning**

Gateway spend-limit support was added to Claude Code's usage warning in version 2.1.225, released August 8, 2026. With it, the limit-reached message names three things: the cap itself, the time at which the cap resets, and the message written by the gateway's operator. The feature depends on the gateway's version as well, since it requires the gateway to be on 2.1.225.